The run had finished, but a technical writer testing agent samples couldn't find the document. He had checked his downloads folder and the top of the project directory, and he was about to search the whole disk for Word files.

He was running the Resume Generator demo for the Claude Agent SDK, from the `resume-generator` directory of the anthropics/claude-agent-sdk-demos repository. That demo saves the generated resume to this path:

```
agent/custom_scripts/resume.docx
```

The file is the 1-page resume that the demo produces after it researches a person with `WebSearch`, generates a JavaScript file using the `docx` library and executes that script. After launching the demo with `npm start "Person Name"`, he should look in `agent/custom_scripts` for `resume.docx` and open it as a Word document.